**Q: How granular is usage reporting for Claude's Microsoft add-ins?**

For Claude for Microsoft 365, the Analytics API breaks out activity along three dimensions: per user, per app and per day. The apps in question are Excel, PowerPoint, Word and Outlook, so an organization can look at a given person's activity in a given app on a given day. Anthropic lists the Analytics API among the controls for deploying the add-ins across an organization, alongside OpenTelemetry, which Enterprise admins can configure to stream prompts, tool calls and document references to their own collector.